A holding company runs Claude Enterprise with a parent organization and several linked subsidiaries. Its platform engineer, Omar, was preparing to collect a separate key from each subsidiary just to see which integrations their staff had asked for.

One key can cover this. The Get Connector Request endpoint has an optional `organization_id` query parameter. With a `read:org_audit` or `read:compliance_org_data` key created for all of the parent's linked organizations, it selects a child organization to read instead of the organization the key was created in. The value is the child's UUID or its `org_`-prefixed ID.

```bash
curl "https://api.anthropic.com/v1/organizations/connector_requests/$DIRECTORY_CONNECTOR_ID?organization_id=$CHILD_ORG_ID" \
    -H 'anthropic-version: 2026-10-21' \
    -H 'anthropic-beta: ce-connectors-2026-09-16' \
    -H "Authorization: Bearer $ANTHROPIC_API_KEY"
```

The `read:compliance_org_data` scope works only while the Compliance API is enabled. The Connectors API is in beta, for Claude Enterprise only, and a child where it is unavailable returns a 404.